**Q: What does it look like in practice when a Small Business plugin skill mistakes missing data for a real figure?**

The "Absent is not zero" file in Anthropic's Small Business plugin lists nine instances across nine different connectors and calls them one mistake. An aging report cut to its top 10 gave receivables of USD 25,907 when the true total was USD 37,055. A P&L summary that omitted expenses suggested a 100% gross margin, with USD 984,591 of expenses in the rows below. A variant with inventory tracking off looked like a product nobody buys, yet it was the best-selling coffee. Four unprocessed older payrolls were read as one payroll due. A processor balance of `available: 0` was read as no money while USD 3,071 was pending.